**Q: My impression was that JetBrains came late to large language models and that its staff are still split on AI. Is that fair?**

Not according to JetBrains CTO Vladislav Tankov. In an interview that Anthropic published on August 13, 2026, Tankov, who said he had been with the company for 10 years, stated that JetBrains was among the very first customers of LLM (large language model) providers. He did acknowledge past doubt: JetBrains had AI skeptics among its customers and inside the company. Over the year before the interview, he said, it moved to seeing that AI is here to stay, which he called a big and foundational change in the technology industry. In his words, "Literally every skeptic in the company has changed."